**Where are attestation comments in the Activity Feed?**

*Our admins leave a comment when they attest a control on the Security posture page. I can't find the text in the Compliance API Activity Feed. Is there at least a flag showing a comment was added or edited?*

There isn't. The feed records neither the comments saved with an attestation nor any mark that a comment exists. An edit leaves only an indirect trace: changing a comment takes a new save, and the feed logs that like any other save with the same value. In an `org_security_control_attestation_updated` activity that means `renewed`, though a same-value save on or before October 23, 2026 (UTC) can appear as `changed`. Nothing in the activity distinguishes a comment edit from another same-value save.